Plain-language answers to procurement questions, based on a person's own data and that person's own Zip permissions, are the stated purpose of one Claude Marketplace listing. The user links Claude to their account on the Zip procurement platform and then asks questions in ordinary words. The integration that makes this connection is the Zip plugin.